A platform engineer runs Claude Code through Bedrock with telemetry turned off. He wants to know whether his setup is missing behavior that colleagues on other setups have, and in particular whether the double left-arrow shortcut will work for him.

Claude Code 2.1.154 closed two such gaps. Streaming tool execution, which had previously been behind a feature flag, became always enabled. That includes sessions with telemetry disabled and sessions on Bedrock, Vertex and Foundry, so it applies to his configuration on both counts.

The `←←` shortcut, which opens the agents view, also began working on Bedrock, Vertex and Foundry and with telemetry disabled. On version 2.1.154 he could use it to open that view from his own setup.